**Design review: model plan for an autonomous coding agent**

*Proposal under review:* build a Claude-based coding agent that works with high autonomy, and launch it on `claude-mythos-5-2`.

**Approach: agreed.** Advanced coding and high-autonomy agentic work call for the capability-first approach, meaning that you begin with a highly capable model and seek efficiency later. The same approach fits complex reasoning, scientific or mathematical work, nuanced understanding, and applications that value accuracy above cost.

**Starting model: change requested.** Capability-first begins on Claude Opus 5.6 (`claude-opus-5-6`). Implement there, optimize the prompts for that model, and evaluate against requirements. As the workflow matures, test a lower effort level (effort trades intelligence for speed and cost) or a more efficient model.

**Availability: unresolved.** Only organizations verified through Anthropic's verification programs, such as the Cyber Verification Program, can use Claude Mythos 5.2. Its capabilities match those of Claude Fable 5.2, which is open to all customers.

**Thinking: note for the plan.** Claude Opus 5.6, Claude Fable 5.2, and Claude Mythos 5.2 each keep adaptive thinking on at all times, so this does not distinguish the candidates.

**Speed: option to record.** Should output prove too slow, fast mode offers as much as 2.5x higher output speed. It carries premium pricing and works only on supported models, so confirm support first.

**Before porting: required.** Any existing code moving to one of these three models needs a pass through the migration guides for breaking changes. For organizations with a zero data retention (ZDR) arrangement, the model's data retention requirements also need checking ahead of use.